`tool_choice` set to `any` or `tool` is forced tool use on the Claude API, and both Claude Fable 5.1 (`claude-fable-5-1`) and Claude Fable 5.2 (`claude-fable-5-2`) reject it with a 400. The restriction arrived with Claude Fable 5.1, as one of its three breaking changes from Claude Fable 5. Claude Fable 5.2 keeps it, so a request carried over from Claude Fable 5 needs the forced setting removed for either newer model.